What fast mode speeds up in the Claude API is described in terms of two separate measures: output tokens per second and time to first token. The distinction is drawn at `https://platform.claude.com/docs/en/build-with-claude/fast-mode.md`, so a developer can compare it with the measure their application depends on. Also on that page are fast mode's pricing and the tokens that pricing applies to, its interaction with caching, and a fallback pattern.